A company's risk calibration, meaning what it blocks and what it lets ship, shows up in its lawyers' past launch reviews rather than in its PRDs. For that reason, ten past launch reviews are what Claude is told to read during setup of Anthropic's product-legal plugin, after first asking about the company, the review process and earlier blocks. "Not the PRDs — *your* reviews," the script says. These instructions come from the `cold-start-interview` skill in the anthropics/claude-for-legal GitHub repository.